A turn in Claude Code can end in different ways, and a hook, meaning an automatically run handler that the user defines, has to be placed on the event matching the ending it cares about. If an API error cuts the turn short, the event is `StopFailure`. If an interrupt ends the turn of the main conversation, it is `Interrupt`. When Claude simply completes its response, the event is `Stop`.